Nothing on disk changes at the moment Claude asks for an edit. The request arrives at the developer's application as a command, and the application then reads, replaces, creates or inserts text in its own environment before reporting back. The four possible commands are named `view`, `str_replace`, `create` and `insert`. A tool executed this way is called client-side, and the text editor tool on Claude Platform (`str_replace_based_edit_tool`) belongs to that category.